**Claude Opus 5 → Claude Opus 5.6. Same family, so I can still turn thinking off for quick calls?**

You can't. Claude Opus 5.6 doesn't let you disable thinking: either omit `thinking` or set its type to `"adaptive"`, and adaptive thinking is on in both cases. For less thinking, lower the effort level.

Two more differences matter when you come from Claude Opus 5. Forcing a tool call is gone, so `tool_choice` must be of type `auto` (the default) or `none`, and you ask for the call in your prompt. The default effort is also lower on Claude Opus 5.6.

On price, Claude Opus 5.6 costs less per token than Claude Opus 5. These are the headline changes rather than all of them, so read the Opus 5 migration checklist as well.